Jonas has hand-edited a set of approval rules and was about to slip them into a large refactoring pull request. He worries that a typo will go unnoticed until after the merge.

Claude Approvals, the GitHub pull request check that reports who still has to approve, tells him beforehand whether the file is valid. To turn it on in observe mode, where the check shows what the policy would decide, Jonas adds `.claude/approvals.yml` at the repository's root in a pull request of its own, from a branch in the repository.

He merges when Claude comments that it "found the policy file in this change valid". If the file is invalid, a failed check titled **This change breaks a policy file** appears, and he fixes the file in that same pull request. After the file reaches the default branch, Claude Approvals can start billing.